Kenji writes TypeScript in VS Code and sees red underlines in code he typed himself. He would like Claude to look at the editor's current complaints, even though Claude hasn't just changed a file.

Claude Code 2.1.285 added an on-demand diagnostics tool for VS Code. With it, Claude in the panel can read the current errors and warnings in the Problems panel, the editor's list of detected issues, at any time. It is no longer limited to the moment right after it edits a file, so Kenji's own errors are within reach.

The release also covers a second situation he may meet. When a window reload interrupts the last message in a tab and no reply will follow, the restored tab now shows a note under that message. Kenji can tell from the note that he shouldn't wait for an answer.